# Design note: a per-plugin history from Compliance API activities

**Goal.** Show one history for each plugin, built from `GET /v1/compliance/activities` in Claude Platform's Compliance API.

**Lifecycle events.** Four activity types describe what happened to the plugin itself: `claude_plugin_created`, `claude_plugin_updated`, `claude_plugin_replaced` and `claude_plugin_deleted`. Replacement has its own type, so the history shows it as a different event from an update.

**Scan events.** `claude_plugin_security_scan_completed` is recorded when a security scan of a plugin completes and produces a verdict. We store `scan_id` and `verdict`, both non-optional. The verdict column accepts five values: `fail`, `pass`, `unknown`, `unspecified` and `warn`. A boolean pass/fail column was rejected because it cannot represent the other three. `plugin_version`, the version that was scanned, appears beside the verdict when it is present.

**Admin events.** `plugin_installation_preference_updated` records an org admin changing the plugin's installation preference.

**Join key.** Grouping uses `plugin_id`, but no source type guarantees it:

- On the four lifecycle types, `plugin_id` and `plugin_name` are each optional and nullable.
- On scan activities, `plugin_id`, `plugin_name` and `plugin_version` are optional and nullable too.
- On preference activities, `plugin_id` points to the plugin that held that name in that marketplace at the moment of the change. It may be null or absent on activities that predate the field, or when the plugin could not be found, as when it was already deleted.

**Decision.** The `plugin_id` column is nullable. Events without an ID go into an "unmatched" list that shows `plugin_name` where one exists, so they stay visible in the history.